**My abstract is in `context` and the body is in `source`. Is that a good split?**

*Loading papers into the Claude API with citations on. I want the abstract to be quotable too.*

Move the abstract into `source`. Claude cites only text found in a document block's `source` content. The optional `title` and `context` fields are passed to the model but never used as cited content. Use `context` for metadata, as text or stringified JSON, because `title` is limited in length:

```json
{
  "type": "document",
  "source": {
    "type": "text",
    "media_type": "text/plain",
    "data": "Abstract: ... Body: ..."
  },
  "title": "Soil Moisture Study",
  "context": "{\"journal\": \"Field Notes\", \"issue\": 12}",
  "citations": { "enabled": true }
}
```

With this layout the abstract and body are citable, while the journal details reach the model without being cited.